**I'd love to get Safety Cases in our bucket but leave out the Transcripts, or maybe send those to a different bucket. Is there a toggle for that in Enterprise Frontier Safeguards?**

No toggle exists for either arrangement. With customer-owned storage in Enterprise Frontier Safeguards (beta), Transcripts and Safety Cases share one bucket, and you can't pick one without the other. A single setting, **Safety Case and Transcript storage**, governs both.

Transcripts are readable copies of your prompts and responses, and they might include requests that never lead to a Safety Case. Any bucket that receives your Safety Cases receives those as well, so plan who can read it.